**Q: SigV4 signing is sorted. What other headers go on the create-telemetry-destination call for Claude Platform on AWS?**

Beyond the signing options and the session token, the reference request sends `anthropic-workspace-id: $ANTHROPIC_AWS_WORKSPACE_ID`, `Content-Type: application/json` and `anthropic-version: 2026-10-21`:

```bash
curl https://aws-external-anthropic.$AWS_REGION.api.aws/v1/organizations/telemetry_destinations \
    -H 'Content-Type: application/json' \
    -H 'anthropic-version: 2026-10-21' \
    --aws-sigv4 "aws:amz:$AWS_REGION:aws-external-anthropic" \
    --user "$AWS_ACCESS_KEY_ID:$AWS_SECRET_ACCESS_KEY" \
    -H "x-amz-security-token: $AWS_SESSION_TOKEN" \
    -H "anthropic-workspace-id: $ANTHROPIC_AWS_WORKSPACE_ID" \
    -d '{
          "endpoint_url": "https://gateway.example.com",
          "workspaces": {
            "type": "all"
          }
        }'
```

The `anthropic-workspace-id` header is the easy one to miss when you adapt a command from another platform, since the equivalent requests for the Claude API and for Google Cloud (Anthropic managed) don't include it. Which workspaces the OpenTelemetry destination covers is set in the body, where `"type": "all"` covers every workspace of the organization.